Owen is adding three buttons to his Zoom app's sidebar. One shows everyone without backgrounds, one shows them with backgrounds kept, and one decorates only the user's own video. He asks how each button should start its layout.

All three call `zoomSdk.runRenderingContext(options)` from the Zoom Apps SDK Layers API. The `view` option is required and is either `"immersive"` or `"camera"`. The optional `defaultCutout` sets the default cutout shape for all `drawParticipant()` calls in that context.

```javascript
// Team mode (person cutout — removes backgrounds)
await zoomSdk.runRenderingContext({
  view: 'immersive',
  defaultCutout: 'person'
});

// Presentation mode (rectangle cutout — keeps backgrounds)
await zoomSdk.runRenderingContext({
  view: 'immersive',
  defaultCutout: 'rectangle'
});

// Camera mode (affects only your video stream)
await zoomSdk.runRenderingContext({ view: 'camera' });
```

Team and Presentation share the same view and differ in the default cutout, while Camera mode uses its own view.